Users report that Claude's chat tells them to "please sign in" but offers nothing to click. On an MCP connector with lazy authentication (public tools work at once, protected tools ask for OAuth), this symptom points to the server's refusal. The server answered with HTTP `200` and `isError: true`, so Claude handed the error text to the model as the tool result. The fix is to fail the HTTP request itself with a `401` and a `WWW-Authenticate` header before the MCP SDK runs. That response brings up the **Connect** button, or a silent token exchange where Enterprise Managed Auth is configured.